**Import block for a Python browser toolset driver, please. Which module holds what?**

A custom driver for Claude's browser use tool, built on the Anthropic Python SDK's beta browser toolset, pulls from three modules. `anthropic.tools` provides `ToolError`. `anthropic.tools.browser` provides the base class, the two result types, the state type, and the two context types. `anthropic.types.beta` provides the typed inputs that member methods receive, along with the tab entry used in the state report.

```python
from anthropic.tools import ToolError
from anthropic.tools.browser import (
    BetaAbstractBrowserToolset20260801,
    BetaBrowserNavigateResult,
    BetaBrowserState,
    BetaScreenshotResult,
    BetaToolsetCallContext,
    BetaURLContext,
)
from anthropic.types.beta import (
    BetaBrowserLeftClickInput,
    BetaBrowserNavigateInput,
    BetaBrowserScreenshotInput,
    BetaBrowserStateTabEntryParam,
)
```

Watch the split on state: `BetaBrowserState` comes from `anthropic.tools.browser`, while `BetaBrowserStateTabEntryParam` comes from `anthropic.types.beta`.